A consultancy keeps each client's work in its own claude.ai Project, and an account director wants the Claude cost for two clients before a pricing meeting.

The Claude API's beta Get Cost By Dimension endpoint has a `claude_project_ids[]` filter for this. It selects usage in specific claude.ai Projects by Project ID, for example `claude_proj_...` or `chan_...`, and the ID is matched exactly. Adding `group_by[]=claude_project_id` breaks out per-Project values.

```
GET /v1/organizations/analytics/cost?starting_at=2026-05-01T00:00:00Z&ending_at=2026-05-08T00:00:00Z&claude_project_ids[]=claude_proj_...&claude_project_ids[]=chan_...&group_by[]=claude_project_id
```

Usage outside a Project never matches, so client work done outside these Projects won't appear in the figures. Grouping by `claude_project_id` can also lower the 31-day range limit and make `ending_at` required.